**Catching traffic that lands in the default workspace**

*I'd like a script that flags any service still sending Claude API requests through our default workspace. The IDs all look alike, so how does it recognize the default one?*

The ID's format won't help, since the default workspace has a `wrkspc_` ID like every other workspace. Look the ID up instead:

1. Take the value of the `anthropic-workspace-id` header from the service's response.
2. Pass it to the Admin API's Get Workspace endpoint, authenticating with an Admin API key.
3. Check the name. The default workspace comes back with `"name": "Default"`.

Every organization has one default workspace, and it can't be renamed. If your script uses List Workspaces instead, pass `include_default=true`, because that endpoint omits the default workspace otherwise.